An online course builder writes whole syllabi with Claude. In code review, a teammate proposes adding automatic backup models for declined requests to the shared client. A reviewer points out that some calls on that client already have `resumption` turned on.

The proposal is client-side fallback: beta SDK middleware, set once on the client, that retries a refused Messages API request on the next model in a list. The existing setting belongs to Resumable Messages. The two can't be combined, and the restriction covers two forms of resuming:

- requests with `resumption` turned on
- the automatic resume in the SDK helpers

Searching the code for `resumption` alone is therefore not enough, because a call that depends on the helpers' automatic resume conflicts as well. For each kind of call, the team picks one feature: the fallback middleware or resuming.